Streaming output and an automatic retry after a refusal can be combined in one Python SDK call to the Claude API. Three arguments do the work: `stream=True` delivers the response as events, `fallbacks="default"` requests the retry on another model, and `betas` carries the beta header. The program then loops over what the call returns.

```python
client = anthropic.Anthropic()

events = client.beta.messages.create(
    model="claude-opus-5-6",
    max_tokens=1024,
    messages=[{"role": "user", "content": "What is a stack canary?"}],
    fallbacks="default",
    betas=["server-side-fallback-2026-07-01"],
    stream=True,
)

for event in events:
    ...
```

This setup is a streamed request with server-side fallback, which is in beta.